In the Claude Enterprise Spend Limits API, `period` names the recurring window during which a spend limit is enforced and after which spend resets. Together with `scope`, it forms the identity of a spend limit: each limit is identified by its `(scope, period)` pair. The API supports one period, `monthly`, and monthly spend resets at 00:00 UTC on the first day of each calendar month. Client code should still treat `period` as an open set and avoid assuming that `monthly` is the only value it can ever receive.